A marketing coordinator dreads campaign days. She writes the email copy in one program, has it turned into code in another, and repeats the loop each time a sentence changes. She would like to hear of a team that shortened this.

Base44's own staff did. Base44 is a platform that turns natural language descriptions into working apps, and Anthropic's case study reports that its internal teams also rely on Claude for operational tasks, apart from the product they offer to users. The example given is marketing email. Messages that previously required multiple tools and iterations now get drafted and coded in one place.

The change addresses the coordinator's complaint directly, since the writing and the coding no longer sit in separate tools. The case study presents this as a sign that Claude's impact at Base44 extends beyond the core product.